A cookbook translator waits for each long section to finish, starts a five-minute countdown, and sends the next section before it ends. The shared glossary still gets reprocessed on some requests.

The countdown starts at the wrong moment. With prompt caching on the Claude Messages API, an entry has a default minimum lifetime (TTL) of 5 minutes, refreshed each time the cached content is used. That lifetime is measured from the start of the request that writes or reads the entry, not from the end of its response. Generation time counts against it, so the window for a follow-up is the lifetime minus the generation time. A translation that takes 4 minutes to generate leaves 1 minute.

The developer can start the countdown when the request is sent. If long responses could delay the next request past expiry, the 1-hour cache TTL is the right choice.